**Q: How do the FactSet and MSCI connectors differ in Claude for Financial Advisors?**

FactSet's connector is for researching what a client holds. It brings multi-asset class content to Claude, including funds and ETFs, news, company fundamentals, analyst estimates and market data, so advisors can research the companies and securities in a client's portfolio. MSCI's connector brings MSCI's proprietary data and analytics into Claude, so wealth firms can assess investment options across public and private markets, monitor performance and evaluate rebalancing opportunities. Both are among the new connectors in Anthropic's Claude for Financial Advisors, the components of the suite that give Claude access to outside providers.